One line of Python caused the trouble at a seed catalog company: `groups = actor.get("groups") or []`. The company's screening service gives ungrouped staff a particular rule set, and requests from people whose teams simply couldn't be determined were landing there too.

The service is an AI security server for Inference hooks (available only to Claude Enterprise organizations), which returns allow or deny verdicts on requests Anthropic sends it. A null or absent `actor.groups` means the groups aren't known. It does not mean the user has none. Expect it on every request whose `actor.id` is null, such as a connection test and many requests from Claude Tag, and also when Anthropic can't look the groups up. The server needs its own default policy for that case:

```python
groups = frame["actor"].get("groups")
if groups is None:
    policy = "groups-unknown"
elif not groups:
    policy = "no-groups"
else:
    policy = "by-group"
```